# Tutorial: a user connects an inventory integration after the chat has started

A store assistant built with the Anthropic Python SDK starts out with one tool. The user then connects an inventory integration that the application couldn't have listed at the first request. With the beta header `inline-tools-2026-09-15`, the Claude Messages API accepts the new tool by value: its full definition rides in a `tool_addition` block of an appended system message, with no name reference to `tools`.

```python
import anthropic

client = anthropic.Anthropic()

response = client.beta.messages.create(
    model="claude-opus-5-6",
    max_tokens=1024,
    betas=["inline-tools-2026-09-15"],
    tools=[{
        "name": "store_hours",
        "description": "Get opening hours for a store.",
        "input_schema": {
            "type": "object",
            "properties": {"store": {"type": "string"}},
            "required": ["store"],
        },
    }],
    messages=[
        {"role": "user", "content": "Is SKU A-204 in stock?"},
        {"role": "system", "content": [{
            "type": "tool_addition",
            "tool": {
                "type": "tool_definition",
                "definition": {
                    "name": "check_stock",
                    "description": "Look up stock for a SKU.",
                    "input_schema": {
                        "type": "object",
                        "properties": {"sku": {"type": "string"}},
                        "required": ["sku"],
                    },
                },
            },
        }]},
    ],
)

for block in response.content:
    if block.type == "tool_use":
        print(block.name, block.input)
```

From the system message onward, `claude-opus-5-6` can call `check_stock` with a `tool_use` block, just as it would call `store_hours`.

The `tools` array and the earlier messages go out unaltered, so the prompt cache keeps hitting and only the appended message counts as new input. The sole exception is a `tools` array without a non-deferred tool (one not marked `defer_loading: true`), and `store_hours` prevents it here.

Resending the same `check_stock` definition, as a retry might, changes nothing. The same mechanism also serves a tool whose schema changes later. The header works on the Claude API, Claude Platform on AWS, Claude Models on Google Cloud (Anthropic managed) and Microsoft Foundry.